`claude-fable-5-2`, `claude-fable-5-1` and `claude-fable-5` are the default deployment names of the Claude Fable models on Microsoft Foundry. Their Claude Mythos counterparts are `claude-mythos-5-2`, `claude-mythos-5-1` and `claude-mythos-5`. None of the six has a Hosted on Azure version, so each deploys as Hosted on Anthropic. The three Mythos models have limited availability. Claude Mythos Preview is a research preview, and on Foundry only invited customers can use it.